**An MCP tunnel can carry OAuth calls as well as MCP traffic**

An MCP tunnel in Claude Enterprise gives Claude a path to an MCP server, and the same tunnel can carry Claude's calls to that server's OAuth authorization server, meaning your identity provider. This is the fix when nothing outside your network can reach the authorization server, a situation in which members can't sign in from Claude. You can skip the work if three things are all true: the authorization server is public, the endpoint URLs that it publishes are public, and no source-IP allowlist on it blocks Anthropic.